A restaurant booking app has two spots where data of the wrong shape would break its code. One is the confirmation Claude writes back, which the app parses; the Claude API feature for that is JSON outputs, set through `output_config.format`. The other is the input Claude hands to the booking tool; that calls for strict tool use, turned on with `strict: true`. Both belong to structured outputs. CMEK organizations cannot use either with Claude Fable or Claude Mythos models.

```json
{
  "name": "book_table",
  "description": "Call this when the user asks to reserve a table",
  "strict": true,
  "input_schema": {
    "type": "object",
    "properties": {
      "party_size": {"type": "integer", "description": "Number of guests"}
    },
    "required": ["party_size"],
    "additionalProperties": false
  }
}
```